# Timeline: the opening of a new /math-proof:siege run

This sequence follows the `/math-proof:siege` skill (math-proof plugin for Claude Code) from invocation through the first round, in a run directory DIR that has no state.md yet.

**Directories.** The skill creates DIR and DIR/judge/ with `mkdir -p`.

**Problem file.** The problem is placed at DIR/problem.md. A file is copied byte for byte with `cp`, and text from the invoking message is written with nothing added, removed or reworded.

**Full read.** The very next action is to read DIR/problem.md in full, because its text is pasted into every judge brief and every worker prompt.

**State file.** DIR/state.md is written with the protocol name, math-proof siege, and the values in force for the seven settings, with any overrides marked. Its first phase is "phase: round 1 plan, attempt 1". Should the run later be resumed, these recorded values govern, and differing settings in the new message produce only a one-line notice.

**Round 1, step (a) Plan.** One `math-proof-judge` sub-agent is launched with the plan brief.

**Step (b) Check.** The ledger.py script prints a verdict. On `WAVE n FLOOR f`, DIR/round1_summary.md is copied over DIR/summary.md and the round proceeds with n query files, starting at DIR/round1_q1.md. The value f is the fewest queries that may come back answered or partial. A `CONCLUDE` verdict makes the same summary copy but ends the loop and begins the proof tail, the closing steps that write proof.md.

**Step (c) Wave.** Workers answer the round's queries.

**Step (d) Screen.** No sub-agent is launched. The phase in state.md advances to the next round's plan, and the same four steps repeat for later rounds, up to MAX_ROUNDS.